**Nobody is waiting on the weekly review digest**

Every Sunday night, a furniture maker's script sends the week's customer reviews to Claude Sonnet 5.5 and stores a summary for Monday. No tools are called and no person watches the screen. The developer never chose how hard the model should think and wants to know what the script has been getting.

The setting is effort, which controls how much Claude Sonnet 5.5 thinks and, with that, quality, latency, and cost. Its levels are `low`, `medium`, `high`, `xhigh`, and `max`. On the Claude API the default is `high`.

That default suits the digest: `high` is the recommended starting point unless a workload is agentic or latency-sensitive, and this one is neither. From there, the developer can compare levels against their own evals, reserving `xhigh` and `max` for work where a quality gain has been measured.